Suppose several projects run in one Claude Console organization funded by the API credits of a Max, Ultra, or Team plan, and one of them shouldn't consume too much. Because every use of a covered product there pulls from a single balance, the control is a workspace spend limit: the project moves into a workspace of its own, and the limit is set on that workspace.